**A scheduler that fires every five minutes and still misses**

Estate agents review draft property listings between messages to a Claude-based writing tool. A job pings the API every five minutes during the wait, yet the next real turn is often billed as if nothing were stored.

The interval is too long for Claude's 5-minute prompt cache. Send the keep-alive request (a replay with `max_tokens: 0`) within 4 minutes of the previous request's start, and every 4 minutes after that. Count from the start of the request, because the cache's 5-minute lifetime runs from there. For a request that began at 14:00, refresh by 14:04, 14:08 and 14:12. Stop when the next turn arrives or the session ends.

A late refresh doesn't recover the entry. Once the cache has expired, the next request, keep-alive or not, re-writes the prefix at the cache write price.